**Q: My MCP tool's inputSchema doesn't say which JSON Schema version it uses. Is that a problem? Can I pick draft-07?**

Leaving it out is fine. Under the Model Context Protocol (MCP) specification version 2026-07-28, an `inputSchema` with no `$schema` field uses the default dialect, JSON Schema 2020-12. This tool definition is a 2020-12 schema:

```json
{
  "name": "calculate_sum",
  "description": "Add two numbers",
  "inputSchema": {
    "type": "object",
    "properties": {
      "a": { "type": "number" },
      "b": { "type": "number" }
    },
    "required": ["a", "b"]
  }
}
```

To use draft-07, declare it explicitly with a `$schema` entry. The entry goes inside `inputSchema`, alongside `type` and `properties`:

```json
{
  "name": "calculate_sum",
  "description": "Add two numbers",
  "inputSchema": {
    "$schema": "http://json-schema.org/draft-07/schema#",
    "type": "object",
    "properties": {
      "a": { "type": "number" },
      "b": { "type": "number" }
    },
    "required": ["a", "b"]
  }
}
```